**Claude Code integrations beyond its surfaces**

Claude Code, Anthropic's agentic coding tool, is not limited to its five surfaces (Terminal, VS Code, JetBrains, Desktop, and Web). It also integrates with three kinds of workflow: CI/CD, chat, and the browser. GitHub Actions and GitLab CI/CD automate pull request reviews and issue triage, Claude Tag on Team and Enterprise plans routes bug reports from Slack to pull requests, and the Chrome integration helps debug live web applications.